Input token counting treats kept messages specially after threshold compaction (beta, `compact_20260112` edit) on the Claude API. When an async tool call is still running at a `compaction` block, you must keep the original messages that precede the block. The model still receives that call along with its latest result. Provided the block contains a summary, those two items are the only parts of the kept messages that count toward input tokens. The reduced count is conditional on the summary being present.